**Making a leaked key harder to use**

A leaked API key or Workload Identity Federation access token becomes much harder to use on covered Claude Managed Agents (beta) endpoints if those endpoints, including the ones for agents, sessions and vaults, refuse traffic from addresses that are not on a list. This approach fits when your organization sends requests from fixed public IP addresses under its control. With Managed Agents it is available on the first-party Claude API only. The feature is IP allowlisting, currently in beta.